**Q: I figured the safest way to improve my Claude app's eval score is lots of tiny tweaks, keeping whichever ones go up. Anything wrong with that?**

Tiny tweaks can be invisible to the eval. The noise floor is the range of score variation that can't be distinguished from chance. When a change's best-case gain sits inside that range, whether you keep or revert it is decided largely by luck.

The cost adds up, too. Each tweak needs a full eval pass, so a string of them spends whole passes while you learn nothing.

Before running a round, estimate the most the change could gain if it works perfectly, and compare that with the noise floor. Spend the pass on a change whose effect could be large enough to see.